# Trust and access boundaries in Claude Code 2.1.341

Several changes in Claude Code 2.1.341 (December 9, 2026) narrowed what Claude could touch without a person's agreement. They fall into three groups: folders, credentials and sensitive files.

**Folders.** Folder trust is the user's confirmation that Claude Code may work in a given directory. The release extended that check to demo mode (`IS_DEMO`) and to background sessions. Setting `projects["<path>"].hasTrustDialogAccepted` to `true` in `~/.claude.json` skips the prompt, and Windows paths in that key use `/`. Claude also began asking before using a worktree that belongs to another repository the user hasn't trusted, a submodule being one example. In VS Code, chats were limited to starting in trusted folders, and the home folder was included in that rule.

**Credentials.** Commands that run in the sandbox lost default read access to saved SSH, cloud and similar logins. Two settings restore it at different scopes. `sandbox.filesystem.allowRead` opens one login, which suits a command that needs a single saved login. `sandbox.credentials.preset` set to `"none"` opens all of them. Claude Desktop was a partial exception: the hiding was paused there, except with telemetry off or on third-party providers where Claude Code's own settings turn on the sandbox.

**Sensitive files.** On Windows only, Bash commands started asking before they write, move or delete shortcuts (`.lnk` files) and system files.